Three connections sit on Kenji's list for his agency's Cowork plugin: a Node script bundled with the plugin, Asana, and a web service that expects a token. Each needs different fields in `.mcp.json`, the file at the plugin root where MCP servers are declared. The examples in the create-cowork-plugin skill, from Anthropic's knowledge-work-plugins repository, show all three shapes, combined here in one file:

```json
{
  "mcpServers": {
    "my-server": {
      "command": "node",
      "args": ["${CLAUDE_PLUGIN_ROOT}/servers/server.js"],
      "env": {
        "API_KEY": "${API_KEY}"
      }
    },
    "asana": {
      "type": "sse",
      "url": "https://mcp.asana.com/sse"
    },
    "api-service": {
      "type": "http",
      "url": "https://api.example.com/mcp",
      "headers": {
        "Authorization": "Bearer ${API_TOKEN}"
      }
    }
  }
}
```

The stdio server, a local process, gets `command`, `args` and `env`. The SSE server uses `"type": "sse"` with a `url`. The HTTP server uses `"type": "http"` with a `url`, and it can also set `headers`, which is where Kenji's bearer token goes.